**Getting a 400 with `tool_reference_unresolved`. Cause?**

A `tool_addition` or `tool_removal` block in your request references a name that isn't declared in `tools`. In mid-conversation tool changes, the Claude beta for offering or withdrawing tools between turns, such a reference returns a 400 error. On the Claude API, `error.details.error_code` is set to `tool_reference_unresolved`.

For example, this reference fails if `tools` declares `get_weather` and no tool named `get_forecast`:

```json
{"type": "tool_reference", "name": "get_forecast"}
```

Correct the name, or declare the tool in `tools` from the start. The beta runs on models that support mid-conversation system messages, with the `inline-tools-2026-09-15` or `mid-conversation-tool-changes-2026-07-01` header.